For work inside the sandbox, Claude Managed Agents (beta) comes with two kinds of built-in tools. Bash runs shell commands there. File operations cover read, write, edit, glob and grep on the sandbox's files. The sandbox is where a session runs, and an environment configures it as either an Anthropic-managed cloud sandbox or a self-hosted one on your own infrastructure. These tools are part of the harness, so you do not build a tool execution layer for them.